**`pause_turn` under the Resumable Messages beta**

`pause_turn`, the Claude Messages API stop reason for a server-tool loop that reached its iteration limit, is continued by token when the request enables Resumable Messages. That feature is in beta and lets one turn span several requests. The application takes the paused response's resumption token and uses it for the continuation. Leaving the token out is risky: a continuation request that has Resumable Messages enabled and carries no token can return a 400 error.